**Mid-conversation nudge: measured effect by executor**

The mid-conversation nudge is a user message reminding an executor model to call Claude Platform's advisor tool (beta), through which it consults a higher-intelligence advisor model. Its effect on task pass rates in Anthropic's testing depended on the executor. Claude Haiku 4.5 gained roughly 7 percentage points. Sonnet executors showed no measurable change. Opus executors did slightly worse, so they should not be nudged.